Diego, a hobbyist who runs a Model Context Protocol (MCP) server for his home weather station, wants to look at early work on a standard document that describes a server to clients. He has been searching GitHub and landing on unrelated projects.

The repository he wants is `modelcontextprotocol/experimental-ext-server-card`, at https://github.com/modelcontextprotocol/experimental-ext-server-card. The MCP Server Card Working Group lists it as its experimental extension repository. That group defines what an MCP Server Card is, the format the document must follow, and how clients discover a card for a given server. The repository is labeled experimental, which Diego should keep in mind before treating anything he finds there as an accepted part of the MCP specification.